**Telling errors and stops apart with Anthropic's TypeScript SDK**

To find out what kind of API error occurred, TypeScript code using Anthropic's SDK can read a field that was put on `APIError` for that purpose on 2026-03-31. It is called `.type` and shipped in release 0.81.0. For structured information about a stop, message responses received a field of their own a day afterward: `stop_details`, introduced by release 0.82.0 (2026-04-01).